**So micro1's pitch is to make recruiters more effective, not just automate them away. Is that a fair reading?**

It matches how micro1 describes itself in Anthropic's case study. micro1's stated aim is to make every recruiter on the planet 100x more powerful through AI-powered interviewing. William Almeida, CRO at micro1, said: "Our goal is to empower recruiters. We want to 10x their efficiency." The case study says micro1's Claude-powered platform lets recruiters focus on high-value decisions rather than routine screenings. Note that the 100x and 10x figures are micro1's goals, not reported results.